`TranscriptsWritesNamingTheKey` is the policy statement that lets the transcripts role write to `transcripts/` in a customer-held Amazon S3 bucket for Enterprise Frontier Safeguards (EFS) on Claude Platform. A write must ask for SSE-KMS (server-side encryption with AWS KMS) and name the CloudFormation stack's key, `RetentionKey`, by its full ARN, so every transcript is encrypted under that key. It must also carry `If-None-Match`, which makes S3 refuse a write onto a name that is already taken.

```yaml
Condition:
  StringEquals:
    aws:SourceIdentity: anthropic-efs-transcripts
    s3:x-amz-server-side-encryption: aws:kms
    s3:x-amz-server-side-encryption-aws-kms-key-id: {"Fn::GetAtt": [RetentionKey, Arn]}
  "Null":
    s3:if-none-match: "false"
```